The cite-then-fetch pattern on Claude Platform splits reading the web into two stages. The web search tool surfaces candidate URLs, Claude inspects their snippets, and the web fetch tool then retrieves the full content of only the two or three results that look relevant. Nothing has to be fetched wholesale upfront. The pattern is useful when the answer lives in long-form content such as documentation pages, articles or specifications, where having the complete page allows Claude to cite specific passages.